**Loaded is nice, but did our Claude Code hook run and block anything? What should I chart?**

Use `claude_code.hook_execution_complete`, the OpenTelemetry log event showing that Claude Code ran the hooks for an event. Its useful attributes are `hook_event`, `hook_name`, `num_success`, `num_blocking` and `num_non_blocking_error`. `hook_name` combines the event and the tool, as in `PreToolUse:Write`.

Filter to records whose `hook_event` is the event of the hook you delivered from the Enterprise Admin Console. Then, for each `host.name`, total each of the three counts over the period you're checking. The counts arrive as text, so convert them to numbers before you add them. They cover all hooks for that event together, not only yours.